Anthropic's eval-audit-and-sweep skill specifies average output tokens per task, and not total tokens, as the x-axis of the token plot in its sweep results. A sweep here runs the same eval over many cells, each a combination of model, thinking setting and effort level. The skill's reason concerns multi-turn agents: their repeated system prompt dominates the total token count, so plotting totals collapses every cell into a narrow band.